Motivation, the reason an instruction exists, is worth writing into a prompt for the Claude API. On current Claude models, including Claude 4.6 and later models and Claude Haiku 4.5, explaining why a behavior is important gives Claude more information about the developer's goals. The responses can then be more targeted. Claude can also generalize from the explanation. For example, a prompt can pair "keep answers brief" with the reason that users read them on a small phone screen.